**How to prepare a production launch on Claude Models on Google Cloud (Anthropic managed)**

Before you send live traffic to Claude Models on Google Cloud (Anthropic managed), the Anthropic-run Claude API that you reach through a Google Cloud project, work through these steps. Each one names where help comes from.

1. **Confirm that the services are enabled.** List them for your project:

   ```bash
   gcloud services list --enabled --project=my-project-id
   ```

   Look for both `claude.googleapis.com` and `anthropic-managed-claude.cloudpartnerservices.goog`.

2. **Grant access.** Every identity that calls the service needs `roles/claude.user`. To look up a permission or a role, open the IAM permissions reference at https://platform.claude.com/docs/en/api/claude-models-on-google-cloud-anthropic-managed-iam-permissions. That reference also gives the audit log types, so keep it open if you configure Cloud Audit Logs. If you have trouble with access or with the Google Cloud account, contact Google Cloud Support at https://cloud.google.com/support.

3. **Send a test request, then run your own code.** For a permission error, begin with the account setup troubleshooting guidance for this offering. For API errors, the team to contact is Anthropic Support. The request passes through your Google Cloud project, but Anthropic runs the API and supports it.

4. **Compare expected traffic with the rate limits.** Check the rate limits for Claude Models on Google Cloud (Anthropic managed) before production traffic moves. If they are too low for the launch, you can request higher ones, and the rate limits documentation for this offering is the place to start. Questions about rate limits belong to Anthropic Support, not Google Cloud Support.